Finding which Workspaces have a particular user profile attached is possible through the Claude API's beta List Workspaces call, `GET /v1/organizations/workspaces`. A request can name as many as 10 profile IDs (`uprof_...`), and a Workspace matches when one of them is attached to it. Paging under this filter runs forward only, using the `after_id` cursor, since `before_id` is not accepted alongside it. The profile IDs go in the query parameter `user_profile_ids[]`.